**Coming from Claude Platform: what changes for EFS on Google Cloud**

A team that already offers Enterprise Frontier Safeguards (EFS) on Claude Platform can't copy its tooling unchanged to Claude Models on Google Cloud (Google managed). EFS is in beta, which Google Cloud calls Preview. It stores retained prompts and responses in a Cloud Storage bucket in the platform's own project. A platform is a company that serves Claude to its own end customers.

The first change is the boundary around EFS traffic. Claude Platform uses a workspace to keep EFS traffic apart from other traffic. On Google Cloud, the platform's Google Cloud project does that job.

The other changes concern Safety Cases, which appear when automated review finds possible misuse:

| Topic | On Google Cloud (Google managed) |
| --- | --- |
| Bucket paths | They contain no organization ID. |
| Case ID | It is a UUID that doesn't start with `rvc_`. |
| Safety Cases API | It isn't available. |

A parser that expects an `rvc_` prefix, or a path template with an organization segment, therefore needs rewriting. Cases arrive in `gs://YOUR_BUCKET/review-cases/`. After investigating one, the platform saves a response file to `gs://YOUR_BUCKET/review-responses/CASE_ID.json` in that same bucket, using the case's `id` as `CASE_ID`. The deadline is 7 calendar days, and Anthropic may take action if it passes without a response.

Inside the project, end customers are told apart by user profile. Each one has a profile, and its ID goes in the `anthropic-user-profile-id` header of every request made for them. The SDK fills the header from a parameter, named `user_profile_id` in Python. A platform that passes along its end customers' headers has to overwrite this one.